**Q: Can the 61,440-character cutoff in Claude Desktop on third-party (3P) telemetry be changed? What range?**

Set the `otlpAttrMaxChars` key to a number of characters from 256 to 15,000,000. It replaces the default length at which the OpenTelemetry export, in the Claude and Code tabs, cuts captured model responses, tool content, and request and response bodies. For example:

```json
{
  "otlpAttrMaxChars": 200000
}
```

One exception applies. The `tool_input` attribute, which belongs to the `toolDetails` capture category, has smaller limits of its own, and `otlpAttrMaxChars` doesn't change them. Before raising the value, confirm that your backend accepts attribute values of the new length and that your collector's request size limit is a few times your longest body.